**Which `order_by` value answers which question**

Ranking in Claude Platform's Usage and Cost Analytics API (beta) is controlled by `order_by`, and each endpoint has its own list of values. Rows come back largest first unless the request sets `order=asc`.

`GET /v1/organizations/analytics/usage` reports token counts by type:

| Question | `order_by` |
|---|---|
| Who consumed the most tokens overall? | `total_tokens` (default) |
| Who generated the most output? | `output_tokens` |
| Who sent the most uncached input? | `uncached_input_tokens` |
| Who called most often? | `requests` |
| How did usage move over time? | `time` |

`GET /v1/organizations/analytics/cost` reports money:

| Question | `order_by` |
|---|---|
| Who cost the most after discounts? | `amount` (default) |
| Who cost the most at list prices? | `list_amount` |
| How did cost move over time? | `time` |

Only `time` is shared, and a time series also needs `time_bucket_width`. A ranking by call count has to go to the usage endpoint. This Python example ranks September's actors, meaning the users, service accounts, and API keys that requests are attributed to:

```python
import anthropic

client = anthropic.Anthropic()

rows = client.beta.organization.analytics.usage.list(
    starting_at="2026-09-01T00:00:00Z",
    ending_at="2026-10-01T00:00:00Z",
    group_by=["actor"],
    order_by="requests",
    limit=25,
)

for row in rows:
    print(f"{row.group.actor}: {row.usage.requests}")
```

The SDK keeps fetching pages while the loop runs, so `limit=25` is a page size and not a cap on the output.

Turning this into a ranking by spend takes little work, because the cost endpoint understands the same filters, dimensions, and time buckets. Call `client.beta.organization.analytics.cost.list`, keep `group_by=["actor"]`, change `order_by` to `amount` or drop it, and read `row.cost.amount`.